"Certificates are handled by the installer" reads the runbook at a marina management startup, where Claude looks up berth assignments through an MCP tunnel in Claude Enterprise. The team installed with a setup token and never created a certificate by hand, so the line felt safe.

It covers too much. With a setup token, the tunnel stack's setup component did create and add the certificate authority (CA), and it does issue and renew the server certificate. Replacing the CA in time for its expiry is a different task, and it falls to you.

That holds for all three certificate options: a setup token, your own CA and your own server certificate. Changing options wouldn't shift it. The startup's corrected runbook has a second line that tracks the CA's expiry date and names the engineer who will replace the CA.